A research software engineer is writing an onboarding guide for scientists at his institute. Before he describes how Claude can work with their Latch account, he wants the exact list of actions the connection offers.

The LatchBio listing in the Claude marketplace gives that list. Its Latch MCP, which connects Latch to Claude, exposes nine tools:

```
list_files
get_file
list_workflows
get_workflow_schema
launch_workflow
list_executions
get_execution
get_task_logs
list_workspaces
```

For his guide, he sorts them by the noun in each name. Two refer to files: `list_files` and `get_file`. Three refer to workflows: `list_workflows`, `get_workflow_schema` and `launch_workflow`. Two refer to executions: `list_executions` and `get_execution`. The remaining two are `get_task_logs` and `list_workspaces`. LatchBio describes the Latch MCP as a way to browse data, start bioinformatics workflows and monitor workflow executions.